**IP (category 4)**

IP, or intellectual property, is the fourth category of the launch review framework in Anthropic's product-legal plugin. Its key question is "Any third-party code, content, or potentially infringing output?" The check covers new open-source dependencies and their license compatibility; because some copyleft licenses create obligations inconsistent with a proprietary product, the specific license is researched. It also covers third-party content such as stock images, fonts and datasets, and features whose output could infringe, such as AI generation or user uploads displayed publicly. The auto-skip applies when there are no new dependencies, no content generation and no user uploads.